**Three kinds of filing in Arfiti Estonia, compared**

According to its marketplace listing, the Arfiti Estonia plugin covers three kinds of Estonian reporting: the VAT (value-added tax) return, payroll and the annual report. Each has its own named documents and formats.

| Area | Timing stated | Named formats or documents |
|---|---|---|
| VAT return | Monthly | KMD2 CSV; XSD-validated XML with the KMD INF annex; EC Sales List |
| Payroll | Not stated | TSD declaration |
| Annual report | Annual | XBRL for the e-Business Register |

The VAT return has the most detail. It is offered in two file formats, CSV and XML, and the XML is checked against an XSD (XML Schema Definition). A pre-close validation gate is also listed under the VAT return, and neither of the other two areas names such a gate.

Payroll is described by its calculation and its declaration. The calculation is gross-to-net, running from gross pay to net pay, and the declaration that accompanies it is the TSD.

Only the annual report is tied to a named destination, Estonia's e-Business Register. Its format is XBRL, or eXtensible Business Reporting Language, a structured format for financial reports.

One further feature falls outside the three filings. Arfiti Estonia also offers a guided build of a full year's books.